A consultant who manages tooling for a small design agency wants something that runs work in stages, checks the results and decides which changes deserve to stay. Before suggesting anything to the agency's owner, she also wants to know whether the maker's identity has been checked by anyone.

Vouch is a plugin listed in the Claude plugin marketplace at claude.com/marketplace/plugins/vouch, and its tagline is "Stage. Verify. Promote." Those three words line up with parts of the plugin: vouch-run executes pipeline stages, vouch-verify attaches verdicts to claims, and vouch-promote gates changes through a tournament.

Her second question is answered by the listing's developer tier, which is Verified. The marketplace explains that Verified plugins come from developers whose identity Anthropic has verified. The label concerns who the developer is, so that is what she can report to the owner.